**Q: I was about to send a DELETE to get rid of a federation rule in the Claude API. Is that how it's done?**

No. The Claude API's beta reference lists an archive call for that job, sent as a `POST` with an `/archive` suffix. Here are the operations on a single federation rule:

```
GET /v1/organizations/federation_rules/{federation_rule_id}
POST /v1/organizations/federation_rules/{federation_rule_id}
POST /v1/organizations/federation_rules/{federation_rule_id}/archive
```

The `GET` retrieves the rule, the plain `POST` updates it, and the last line archives it. Each one requires an OAuth access token with the `org:admin` scope, obtained from `ant auth login --scope org:admin` or a workload identity federation rule. Admin API keys are not accepted.